**`TimeoutError`: the limit on an unanswered programmatic call**

`TimeoutError` is the exception that Claude's script receives when a programmatic tool call goes unanswered for about 4 minutes. Programmatic tool calling, a Claude API feature that requires `code_execution_20260120` or later, lets Claude's Python code call your tools and pause until you send each result. The count begins when the code makes the call, which happens before the paused response reaches your client. That response includes an `expires_at` timestamp for the container, but it falls after the timeout, so it is the wrong value to use as a deadline.